The `cold-start-interview` skill of the privacy-legal plugin (Anthropic's claude-for-legal repository) tells Claude to give non-lawyer users a notice once, without repeating it on every output. The notice says they can use every feature: triage, DPA (data processing agreement) review, PIAs (privacy impact assessments), DSAR (data subject access request) responses, reg-gap analysis and policy monitoring. It also says outputs will be framed as research for attorney review, not as verdicts. In place of "cleared to sign," the user gets "here's what I found and here are the questions to ask before you sign."